**Design constraints for middleware that rewrites Claude API requests**

Some applications place a layer in front of the Claude API that trims history, prunes tool definitions or rebuilds each request from scratch. Such a layer must recognize when an assistant turn involving server tools (tools that Anthropic runs, such as web search) is still in progress, because four parts of the request are fixed until that turn ends.

**Tool definitions.** If the first request declared web search as below, the continuation of a `pause_turn` response sends the same value again.

```python
tools=[{"type": "web_search_20250305", "name": "web_search", "max_uses": 10}]
```

Pruning is equally unsafe when Claude has called a server tool and a client tool together and the server tool is waiting for the client results. Dropping the waiting tool produces a 400, for example one whose message ends ``but no `web_fetch` tool was provided``. Restoring the original `tools` array resolves it.

**The latest paused response.** `pause_turn` means that the API paused its server-side loop on a long-running turn. The paused content goes back as an `assistant` message, unchanged.

**Earlier paused responses.** Each continuation returns only new content. A trimmer that removes a previous paused response loses the work in it, and the request can fail with a 400. All of them stay in `messages` in their original order.

**The container ID.** Responses that involve the code execution tool include a `container`. The layer stores its ID and sends it with the continuation. Otherwise the request runs in a new container without the files created earlier in the turn.

The layer also owns the repeat logic. A continued turn can pause again, so it inspects `stop_reason` on every response and continues until a different value arrives, with a cap on the number of continuations like the cap on any retry loop.